**Q: Reading the Zoom plugin's Express OAuth example, I believe it refreshes tokens slightly before they expire instead of waiting for expiry. Correct?**

Yes. The `getValidToken(userId)` helper in the Zoom plugin's authentication guide uses a 1-minute buffer. It loads the user's stored tokens and refreshes when the access token has already expired or will expire within a minute:

```javascript
if (tokens.expiresAt < Date.now() + 60000) {
```

The refresh is a POST to `https://zoom.us/oauth/token` with the body `grant_type=refresh_token&refresh_token=${tokens.refreshToken}` and the client ID and secret as Basic credentials. The helper saves both tokens from the response, along with a new expiry, and returns the new access token:

```javascript
await storeTokens(userId, {
  accessToken: response.data.access_token,
  refreshToken: response.data.refresh_token,
  expiresAt: Date.now() + (response.data.expires_in * 1000)
});
```

If the stored access token is still outside the buffer, the helper returns it unchanged.